**How often Claude Code repeats a plugin suggestion**

Once every three sessions is the most often a user sees Claude Code suggest a particular plugin, and never again after the plugin is installed. A second cap affects just the line displayed before the first message: it no longer appears when the plugin has been shown a combined two times. Both counts add up the two surfaces involved, which are the spinner tip, shown below the spinner while Claude responds, and the session-start notification, triggered by a `cwd` signal match.